A prerequisite of the Claude Tag API (beta, Claude Enterprise only) is an existing Slack connection. Claude Tag, the feature that makes Claude a teammate in Slack, must already be set up with at least one Slack workspace or Enterprise Grid. The API doesn't create that connection: connecting a workspace is among the tasks that stay in claude.ai. After it is made, the API can list the connected workspaces and set up channels in them.